**Q: I assumed the export file from Claude Desktop was locked to my account, so I left a copy on a shared drive. Is that a problem?**

Yes, it is. The zip file that Claude Desktop exports for Claude for Government isn't encrypted, and anyone who has it can read it. That includes any passwords or keys written in your data, for example one pasted into a chat, one stored in a file, or one passed in a local MCP server's arguments.

Keep the file private, copy it to your new computer only in a way that your organization allows, and delete every copy of it when you no longer need it. The copy on the shared drive counts as one of those.